A higher temperature produces more creative and diverse text from a language model, temperature being the parameter that controls the randomness of predictions during generation. Several variations in phrasing become possible, and for fiction the answers themselves can vary as well. Users adjust temperature to encourage the model to explore rare, uncommon, or surprising word choices and sequences instead of selecting only the most likely predictions.